Once the leftover failures of a stalled eval hill-climb on a Claude-powered app have been sorted by root cause, each cluster gets its own treatment, for example a grader fix, a harness repair or a reorganization. One more content round aimed at everything is avoided. The sorting round has no content diff to record, so the number of failures per bucket is what gets written to that round's file, `vN/change.md`.